# The structure of "Give Claude the right context" on Claude Academy

"Give Claude the right context" is a Claude Academy course made up of four modules. In order, they are "Put a file in a request", "Answers that point to their sources", "Count, cache, and batch", and "Keep an agent inside its context window". One course quiz, listed at 10 minutes, follows the last module, and a completion badge comes after the quiz.

The first half of the course deals with files and documents. Its opening module, "Put a file in a request", contains two lessons. "Send Claude an image or a PDF" covers including either kind of file in a request. "Reuse a file with the Files API" introduces the Files API as the way to use the same file again.

The second module, "Answers that point to their sources", also has two lessons, and both concern documents that Claude answers questions about. In "Show where Claude's answers about your documents come from", a learner studies how to make the origin of an answer visible. The next lesson, "Send Claude only the documents that match a user's question", is about narrowing what goes into a request to the material that fits what the user asked.

Together, these four lessons move from getting a file in front of Claude to choosing which documents to send and showing where the answers come from. The remaining two modules take up counting, caching and batching, and then keeping an agent inside its context window.